**Spot the bug: three outcome setups (Claude Managed Agents beta, Python SDK)**

An outcome is a graded task, sent to a session as a `user.define_outcome` event. Each setup below has one fault.

**A.**

```python
{
    "type": "user.define_outcome",
    "description": "Write a churn report in Markdown",
    "rubric": RUBRIC_MD,
}
```

**B.** A correct outcome event for that churn report is sent, followed by a `user.message` saying "Please begin."

**C.** An outcome is described as "fixes the reported bug". The `initial_events` array of the create call lists the outcome first and then a `user.message` holding the bug report.

**Answers**

**A.** The rubric is a bare string. It must be an object in one of two shapes: `{"type": "text", "content": RUBRIC_MD}` for inline Markdown, or `{"type": "file", "file_id": rubric.id}` for a file uploaded once through `client.files.upload(...)` and reused across sessions. The absence of `max_iterations` is not a fault. Of the event's four fields (`type`, the `description` string, the required `rubric`, and `max_iterations`), that integer is the optional one.

**B.** The message should be deleted. Receipt of the outcome is what starts the agent, and `description` already tells it what to work toward.

**C.** Here the message is legitimate, because a generally worded outcome needs the bug report as input, and this is the single case in which a `user.message` accompanies an outcome. The fault is the order. The message goes first and the outcome second, both within the same `initial_events` array.